"Participant list/video tiles desync" names a problem covered by the iOS common-issues guide in the Zoom plugin's Video SDK skill, which is part of Anthropic's knowledge-work-plugins repository. The symptom is a Zoom Video SDK iOS app whose list of participants or video tiles has fallen out of sync. The guide's first instruction reads: "Rebuild UI from delegate events, not cached arrays only." Its second is to handle reconnects as well as the app's transitions between foreground and background.